`hello_server.py`, the sample for testing MCP tunnels on Claude Platform (research preview), is a complete Python MCP server in a few lines. It creates an `MCPServer` named `hello-server`, exposes one tool by decorating `hello` with `@mcp.tool()`, and serves over the `streamable-http` transport on `0.0.0.0`, port 9000, with `stateless_http=True`.

```python
from mcp.server import MCPServer

mcp = MCPServer("hello-server")


@mcp.tool()
def hello(name: str = "world") -> str:
    """Say hello to someone."""
    return f"Hello, {name}!"


if __name__ == "__main__":
    mcp.run(transport="streamable-http", host="0.0.0.0", port=9000, stateless_http=True)
```